**`VertexClient` and `BedrockClient` in the Ruby SDK**

`VertexClient` and `BedrockClient` are the names that the Anthropic Ruby SDK's Vertex and Amazon Bedrock clients took in version 0.1.0-beta.7, released 2025-05-15. The rename was listed as a breaking change, so code written for earlier versions had to be updated.

```ruby
VertexClient    # previously Vertex::Client
BedrockClient   # previously Bedrock::Client
```